Two questions land on Tomás, the Slack administrator at a logistics company, on the same morning. A dispatcher asks which setting wins when the channel and the workspace differ. A developer asks where the agent's credentials and repository permissions are explained.

The `config-guide` skill in the `claude-tag-troubleshoot` plugin, a reference for configuring @Claude (the agent that responds when tagged in chat), handles these in separate reference files.

For the dispatcher, the file is `agents-and-scopes.md`. It covers agents, agent scopes, the resolution chain and per-field inheritance.

For the developer, it is `identity-profiles.md`. That one covers identity profiles, scopes, rules, credentials and repo permissions.

The skill's `SKILL.md` tells Claude to read the file that matches the user's topic, so each question leads to its own short, self-contained document in the skill's directory.